Dario drives a delivery van all day and wants to loosen his stiff hips. He has nine browser tabs open with stretching advice from different websites, and he cannot remember which stretch came from where.

Claude in the desktop app can do this work for him. It researches exercises for a specific need, whether physical therapy, general fitness, injury recovery or flexibility, and builds a structured routine. With the "Read and Write Apple Notes" desktop extension connected in the Claude app on his Mac, Claude saves that routine directly to Apple Notes. Dario describes his goal, his limitations and the format he wants, and he ends up with one organized program to check during workouts instead of scattered pages.

Claude's research does not replace medical advice. Dario should show the routine to a doctor or physical therapist before starting it.